`python3`, at version 3.8 or newer, is a tool that the code-modernization plugin for Claude Code depends on for its map, extract-rules, verify and report commands. On Windows it may be `python` or `py -3`, and the plugin's `modernize-preflight` command says to use whichever runs Python 3 wherever a command says `python3`. Without it, the dependency scripts, the shard builder, the proof scripts and the HTML report can't run.